**A final test before rollout day**

A project manager at a housing authority must sign off on a Claude Desktop deployment to Claude for Government. The sign-in screen looks right, but she wants evidence that each person's own settings arrive.

She signs in as a provisioned test user and sends a message. Claude should reply, and the model picker should list the models expected for that user's seat tier. What the app offers should match the user's product availability settings, and any organization-managed connectors should appear.

For an end-to-end test, a short banner message is set on the tenant Config page during rollout. If it appears across the top of the app after sign-in, per-user delivery is working.

If sign-in succeeds but none of these settings arrive, the thing to re-check is the configured address that points the app at Claude for Government.